**Q: How do I debug a key that won't attach on Claude Platform on AWS? And why does one CloudTrail event lack the encryption context?**

Begin with the policy. Print what's on your customer-managed encryption key (CMEK) and compare it with the policy on the setup page:

```bash
aws kms get-key-policy \
  --region <REGION> \
  --key-id <KEY_ARN> \
  --policy-name default
```

If attaching still fails, open CloudTrail in the AWS account that holds the key and find the denied `kms:` event. That event shows the calling principal. It shows the encryption context only for cryptographic calls, so an event for another kind of call comes without it. Fix what the event points to, then click **Save** again.